**Tavily: web data inside Claude Code**

Tavily is a plugin listed in the Claude marketplace. Its stated purpose is to help developers build AI applications with real-time web data, drawing on Tavily's search, extract, crawl and research APIs. In Claude Code the plugin takes the form of a suite of skills, and those skills are powered by the Tavily CLI, Tavily's command-line tool.

The skills work at different scales. At the widest, search runs across the web and returns what the listing calls LLM-optimized results, meaning results tuned for a large language model. At the narrowest, extraction takes a URL and pulls out its clean content. The listing says that extraction covers JavaScript-rendered pages as well.

Two further skills treat a whole website as the unit of work. Crawling goes through an entire site and turns it into local markdown files, and semantic content filtering is available for crawls. Mapping answers a different question: the map skill discovers all the URLs on a site. A developer who wants the pages themselves on disk would crawl, while one who wants to know which addresses exist would map.

Tavily's listing also describes the shape of the output. Results are structured as JSON so that downstream processing is easy, which matters when the web data is meant to feed another step of an application.